`public_key` is the base64 field on each key in the verifier key set of the Access Transparency transparency log (beta, Compliance API). Decode it, take its SHA-256 yourself, and you have the key's fingerprint. Keep the key only when that fingerprint is listed in Anthropic's Published key fingerprints table and you support the algorithm. The table also gives each key's dates and determines which signers are required, whatever the key set contains. A newly fetched checkpoint is therefore rejected when a required key is absent from the key set.